A developer of a survey-analysis dashboard wants to drop a departed colleague from the group allowed to try the app before launch. The Claude Console won't let him, and he has a half-finished edit sitting on the same tab.

That unsaved edit is the obstacle. On a Linked billing app, the Claude Platform OAuth beta feature that bills requests to linked organizations, the Console blocks removing a saved test user while the **Settings** tab has unsaved changes. To remove the colleague:

1. Click **Save changes** or **Discard** to clear the pending edit.
2. Take the person's address off the **Test users** list.
3. Click **Remove** when the Console asks.

No further **Save changes** click is needed. Because removal ends every connection to the app that the colleague approved, he should check those connections before he confirms.